`content.read` supplies the bytes of a downloaded Claude Managed Agents session file, where `content` is the object returned by the Ruby SDK's `client.beta.files.download`. The download method takes a file ID, for instance the ID of the first entry in a session's file listing. Ruby's `File.binwrite` then saves those bytes under a local name.

```ruby
files = client.beta.files.list(scope_id: "sesn_abc123", betas: ["managed-agents-2026-04-01"])
content = client.beta.files.download(files.data[0].id)
File.binwrite("output.txt", content.read)
```